A freelance developer, Tomás, is building a comparison table for a client who runs a translation agency. The client asked which ways of configuring thinking each Claude model will accept, with one column for each option.

Tomás can get the columns from the Anthropic Terraform provider. In its `anthropic_models` data source, `items.capabilities.thinking.types` has four nested attributes, one per thinking type: `adaptive`, `between_tools`, `disabled` and `enabled`. Each of the four contains a read-only Boolean named `supported`, so every cell of his table is a true or false value.

```hcl
data "anthropic_models" "all" {}

output "thinking_types" {
  value = {
    for m in data.anthropic_models.all.items : m.id => {
      adaptive      = m.capabilities.thinking.types.adaptive.supported
      between_tools = m.capabilities.thinking.types.between_tools.supported
      disabled      = m.capabilities.thinking.types.disabled.supported
      enabled       = m.capabilities.thinking.types.enabled.supported
    }
  }
}
```

With `model_lifecycle` omitted, the rows cover `active` and `deprecated` models.